**Q: I plotted the knowledge graph I built with Claude and it's just a tangle of identical dots. How do I make the picture tell me something?**

Encode two things visually: size for degree (the number of edges touching a node) and color for entity type. The Claude Cookbook knowledge graph guide does this in Python with NetworkX and matplotlib, where `COLOR` is a dict from entity type to hex color:

```python
pos = nx.spring_layout(G, k=1.5, seed=42)
node_colors = [COLOR[G.nodes[n]["type"]] for n in G.nodes]
node_sizes = [300 + 200 * G.degree(n) for n in G.nodes]
nx.draw_networkx_nodes(G, pos, node_color=node_colors, node_size=node_sizes, alpha=0.9)
```

The large nodes are the hubs, the entities that tie your corpus together. A plot that is mostly one color means the corpus is narrow, while a good mix means the extractor is finding people, places and things.